Which terms did the platform have on the day it marked the customer? On Claude Platform, that question comes first when a feature covered by a customer's Enterprise Frontier Safeguards (EFS) approval won't turn on, perhaps with the status lingering at `pending`. If the explanation lies elsewhere, the platform asks its Anthropic account team, and one without an account team contacts Anthropic's sales team. If the platform had only the zero data retention (ZDR) terms, the mark itself is what leaves `storage` set to `inactive`.